A pull or merge request number such as `#1234`, or that request's URL, acts as a filter when entered in the dispatch input of Claude Code agent view, the research-preview screen opened with `claude agents`. The list narrows to the background session working on that request. If such a session exists, Claude Code selects its row instead of dispatching a new session. URLs of any other kind filter differently: they show the session whose first prompt contained that URL.